**In what order should I inspect fields to classify a Compliance API error?**

*Building a dispatcher that maps each failure to a handler. There's a status, a type, a message, and sometimes a code. What wins?*

Begin with the HTTP status code paired with `error.type`. Both values are part of the Claude Compliance API contract, which makes the pair a dependable key. Most errors are identified at that point. A few responses share both values: for example, "Compliance API is not enabled for this organization" and the key-not-restricted error are each a 400 `invalid_request_error`. For those, read `error.details.error_code` if the response carries one (the second has `api_key_not_restricted_to_organization`). Only when no code is present does the message become the tiebreaker.